**Showing Claude's output as it is produced (Claude Agent SDK)**

An interface that displays text while Claude is still generating it needs the raw streaming events from the API: text deltas and tool input chunks. The Claude Agent SDK withholds these unless partial messages are turned on. Python applications enable `include_partial_messages`, and TypeScript applications enable `includePartialMessages`. Once that is done, the events arrive in real time as `StreamEvent` messages, one of the SDK's five core message types.